# Worked example: resolving two fallback attempts in the beta Claude Messages API

This request fragment for `POST /v1/messages` is sent with the `server-side-fallback-2026-07-01` beta header, under which the rules below apply. `fallbacks` lists substitute models to try after a policy decline.

```json
{
  "speed": "fast",
  "thinking": {"type": "between_tools"},
  "output_config": {
    "format": {"type": "json_schema", "schema": {"type": "object"}},
    "task_budget": {"type": "tokens", "total": 200000}
  },
  "fallbacks": [
    {"model": "<model-a>", "output_config": {"format": null}},
    {"model": "<model-b>", "output_config": null, "speed": null, "thinking": null}
  ]
}
```

The `task_budget` tracks tokens across contexts. `"tokens"` is the only supported `type`, and `total` (minimum 1024) spans all contexts in the session. Since `remaining` (minimum 0, used with client-side compaction) is absent, it defaults to 200000.

**Attempt on model A**
- Format: `output_config` merges field by field, and `format` is `null`, so there is none. Omitting it would have inherited the schema.
- Task budget: inherited if model A accepts a budget of that size; otherwise there is none.
- Speed: `fast`, because the request asks for it, but only if the organization can use fast mode on model A; otherwise `standard`.
- Thinking: `between_tools` if supported. If not, `disabled` where model A supports it, and failing that, the type model A uses when a request omits `thinking`.

**Attempt on model B**
- The null `output_config` removes both format and task budget and selects model B's default effort.
- The null `speed` gives `standard`.
- The null `thinking` gives the type model B uses when a request leaves `thinking` out.

A request with no `task_budget`, or an entry setting it to `null`, also produces an attempt without a budget. A request's `thinking.display` still applies where the fallback model allows it.